# How Claude Code reports a resume that misses its worktree

A git worktree is a separate working directory with its own files and branch, and a Claude Code session started with `--worktree` edits files there instead of in the main checkout. The tie between the session and that directory is the worktree binding. When a person resumes such a session interactively and Claude Code can't put it back in the worktree, it prints one of four messages. They fall into two pairs, depending on whether the binding survives.

**Binding cleared**

- `Your worktree <path> no longer exists`: the directory was removed. The session goes on in the current directory without isolation, and nothing needs to be done.
- `Did not re-enter your worktree <path>`: Claude Code judged the binding unsafe and refused it. The session carries on without isolation. The text includes the specific refusal, which matters because some refusals are fixed by recreating the worktree and others by changing its path.

**Binding kept**

- `Could not verify your worktree <path> this time`: the check didn't succeed, usually for a transient reason. The session runs in the current directory without isolation, and resuming again retries the check. If the message keeps returning, enter the worktree in a new session and read the refusal it produces. That refusal can point at the main checkout's git metadata rather than the worktree's.
- `Could not re-enter your worktree <path>`: Claude Code couldn't vouch for the worktree from the place where it was launched. The most common cause is launching from inside the worktree itself. The remainder of the message names the fix.

The opening words are similar, particularly `Did not re-enter` and `Could not re-enter`, yet the first drops the binding and the second retains it.